**Briefing: Claude in YMCA South Australia's FY27–30 Strategy**

**Organization.** YMCA South Australia delivers recreation, aquatics, gymnastics, children's services, and allied health programs across more than 65 locations, with around 1,250 staff and a small corporate services team. It uses Claude for Nonprofits.

**Strategic status.** Anthropic's case study on the organization reports that Claude is formally embedded in its FY27–30 organizational strategy. That strategy includes a more integrated data foundation. The challenge the case study describes was that each site generates its own membership, attendance, financial, and program data, and comparing performance meant working across multiple databases and thousands of records.

**Near-term priorities.** The case study names these priorities:

1. Adoption is to broaden through phased change management.
2. Custom skills, which encode organizational knowledge, brand standards, and procedures, are to expand for structured site autonomy. That term refers to center managers reviewing financials, checking organizational alignment, and shaping new program proposals independently at the ideation stage.
3. AI tools are to be packaged so that any staff member can access them.

**Leadership view.** Devan Seamans, Head of Marketing and Technology, distinguished between what the organization had already seen and where it intends to go. In Seamans's words, "Claude is already proving what's possible with individual data exports." Looking forward, Seamans said, "The future for us is about Claude becoming embedded infrastructure: a core part of how we operate, report, and serve our communities."